**I'm on Node and want Claude to drive a browser and a desktop at once. What does the setup look like in the TypeScript SDK, and how do I clean up afterwards?**

Construct both beta toolsets, pass them to `toolRunner`, and close them in `finally`. `MyBrowser` and `MyDesktop` below are your own driver classes. `backend`, `display`, `urlPolicy` (your check before `navigate`) and `confirm` (your approval callable) also come from you, and `client` is the SDK client.

```typescript
const browser = new MyBrowser(backend, { urlPolicy });
const desktop = new MyDesktop(display, { confirm });
try {
  const runner = client.beta.messages.toolRunner({
    model: "claude-opus-5-6",
    max_tokens: 1024,
    tools: [browser, desktop],
    messages: [
      { role: "user", content: "Copy the heading on example.com into the open text editor." }
    ],
    stream: true,
    runToolsEagerly: true
  });
  for await (const stream of runner) {
    console.log(await stream.finalMessage());
  }
} finally {
  await Promise.all([browser.close(), desktop.close()]);
}
```

With `runToolsEagerly: true`, a call can start before the response has ended.